A sailing club's race officer wants three things on screen while an agent compiles regatta results: what it says, which tool it picks up, and any failure. The developer's first attempt reads the same property from every event.

Events on a Claude Managed Agents session stream keep their data in different fields depending on type. In the PHP SDK, `agent.message` carries `$event->content`, a list of blocks whose `$block->text` is read only when `$block->type === 'text'`. `agent.tool_use` holds the tool name in `$event->name`. `session.error` is read with `$event->error?->message` and a fallback such as `'unknown'`.

```php
// $stream comes from streamStream()
foreach ($stream as $event) {
    match ($event->type) {
        'agent.message' => array_walk(
            $event->content,
            static fn($block) => $block->type === 'text' ? print($block->text) : null,
        ),
        'agent.tool_use' => print("\n[Using tool: {$event->name}]\n"),
        'session.error' => printf("\n[Error: %s]", $event->error?->message ?? 'unknown'),
        default => null,
    };
    // approval handling and exit checks follow
}
```